On two cloud platforms, Claude Models on Google Cloud (Anthropic managed) and Claude Platform on AWS, the Admin API's workspace endpoints are reached through the platform's own base URL and credentials. These replace the options used elsewhere on Claude Platform: a Console Admin API key, an access token with the `org:admin` scope, or a personal or service account key scoped to the organization. The Admin API is the interface for creating, listing and archiving workspaces from code.